Some marketing reports come due again and again, such as the channel readout every week or the campaign report every month. To have these ready on time, a team using Claude can either save the report's steps as a skill or run the report on a schedule. Whoever picks the schedule should open the scheduled task afterward and look at its approval mode, because new ones might act without requesting approval first.